`output_config: { format: Output }` is how a `client.messages.create` call in the Anthropic Ruby SDK requests structured output, a response that follows a JSON schema. The `format` value is the class itself, here `Output`, which inherits from `Anthropic::BaseModel`. Calling `message.parsed_output` on the result returns the response as an instance of that class.

```ruby
message = client.messages.create(
  model: Anthropic::Model::CLAUDE_OPUS_5_6,
  max_tokens: 1024,
  messages: [{ role: "user", content: "give me some famous numbers" }],
  output_config: { format: Output }
)

message.parsed_output
```